**Q: How do I stop a proactive agent from telling the user the same thing twice?**

Have it keep track of what it has already said. In "Building always-on agents," Anthropic lists past messages as one type of memory that an always-on agent should store, so that nothing is repeated across runs (a run being one brief period of work between stretches asleep).

The guide gives two ways to do this. The agent can record what it has told the user in a separate file that is loaded at the start of each run. Alternatively, the worker, which is the background service that reads events and starts runs, can load the agent's last few messages with the user.